Deciding whether extra spending is worth it takes two numbers: the speed reachable at today's cost per task, and the speed reachable up to the cost limit. A measured latency search on a Claude API workload supplies both. Among configurations that meet the quality bar, any second-wait limit and the cost limit, it finds the fastest on the chosen wait that costs no more than the current setup, then the fastest overall. The difference is what added dollars purchase. These are the search's two results.